Marking a background call as failed does not halt the work behind it, so an async tool loop on the Claude Messages API has to stop that work separately. Anthropic's Python tutorial first builds the closing results in `unsent`, then wipes its tracking of open calls, stops the work, and records results in the history only if any exist:

```python
running.clear()
packages.clear()
stop.set()
executor.shutdown(wait=False, cancel_futures=True)
if unsent:
    add_results(unsent)
```

When `unsent` is empty, the history stays untouched. These lines finish the cleanup function, `end_running_calls()`.